To write descriptions for a travel blog's photos, a developer built a script that downloads each published picture, encodes it and sends it to Claude. The photos are already hosted online, so those steps are avoidable.

The Claude Messages API accepts an `image` block whose source type is `url`, a reference to an image on the web. It goes in a user message ahead of the text block with the question. With the Python SDK and `claude-opus-5-6`:

```python
client = anthropic.Anthropic()
message = client.messages.create(
    model="claude-opus-5-6",
    max_tokens=1024,
    messages=[
        {
            "role": "user",
            "content": [
                {
                    "type": "image",
                    "source": {
                        "type": "url",
                        "url": "https://platform.claude.com/docs/images/vision-example.jpg",
                    },
                },
                {"type": "text", "text": "Describe this image."},
            ],
        }
    ],
)
```

The developer swaps in each blog photo's address. URL sources are unavailable on Amazon Bedrock and Claude Models on Google Cloud (Google managed), which take base64 only.